The manifest `name` in `.claude-plugin/plugin.json` decides whether an upload replaces a plugin in Claude for Government. If an archive's `name` matches a plugin already added, the archive replaces it, whatever the two versions say. Consider a plugin added with this manifest:

```json
{"name": "acme-skills", "version": "1.0.0", "description": "Agency writing skills"}
```

Any later archive named `acme-skills` replaces it. Each upload should still get a new `version`, so that older Claude Desktop versions pick it up.